Kofi is adding type hints to a Python inventory script that lists everything his team has on Claude Platform. He annotated all five listing helpers with the same page type, and several of them don't match what actually comes back.

List methods in the Anthropic Python SDK use two different page types, the containers in which list results are returned. Message batches and models use `SyncPage`. Files, skills and skill versions use `SyncPageCursor`.

```python
client.messages.batches.list(**params)           # SyncPage[MessageBatch]
client.models.list(**params)                     # SyncPage[ModelInfo]
client.files.list(**params)                      # SyncPageCursor[FileMetadata]
client.skills.list(**params)                     # SyncPageCursor[Skill]
client.skills.versions.list(skill_id, **params)  # SyncPageCursor[SkillVersion]
```

With `client` as the SDK's client object, Kofi's batch and model helpers should be annotated with `SyncPage`, and his other three helpers with `SyncPageCursor`. The type in brackets names the kind of record that each page holds.